Type mismatches pile up in a hiking-trail app's Go code. The developer moved the bulk job that writes trail descriptions over to the beta service, but each entry is still built with `MessageBatchNewParamsRequest` and a slice of `MessageParam`.

A message batch is a set of Messages API requests that Claude Platform processes asynchronously. On `client.Beta.Messages.Batches` in the Claude Go SDK, which serves batches that need a beta feature, the inner types change as well. Each request is a `BetaMessageBatchNewParamsRequest`. Its `Params` is a `BetaMessageBatchNewParamsRequestParams`, and the `Messages` in it are `BetaMessageParam` values instead of `MessageParam` values.

```go
// msgs is a []anthropic.BetaMessageParam
req := anthropic.BetaMessageBatchNewParamsRequest{
    CustomID: "trail-1",
    Params: anthropic.BetaMessageBatchNewParamsRequestParams{
        Model:     "claude-opus-5-6",
        MaxTokens: 16000,
        Messages:  msgs,
    },
}
```

The finished requests go into a `BetaMessageBatchNewParams`, the struct that also carries `Betas`.